**Q: Canopy build plan: where do the types for issues, sprints, boards and comments live? And the enums?**

They are Zod schemas in `shared/src/schemas/`. The Canopy build plan (`prompts/canopy/BUILD_PLAN.md` in Anthropic's archived `riv2025-long-horizon-coding-agent-demo` repository) points each entity to its own file:

- `issue.ts`: `CreateIssueSchema`, `UpdateIssueSchema`, `IssueSchema`, `BulkUpdateIssuesSchema`
- `sprint.ts`: `CreateSprintSchema`, `UpdateSprintSchema`, `SprintSchema`
- `board.ts`: `BoardSchema`, `BoardColumnSchema`, `UpdateBoardSchema`
- `comment.ts`: `CreateCommentSchema`, `CommentSchema`

The four enums `IssueType`, `Priority`, `SprintStatus` and `StatusCategory` sit in `common.ts`. The plan treats the Zod schemas as the canonical type definitions for this JIRA-like app and says code should always import types from `@canopy/shared` and never redefine them.